**Two ways to connect Claude for Excel, compared**

Claude for Excel is the Excel add-in within Claude for M365. It can be used with a Claude account or through a third-party platform, and the route decides where the list of models comes from.

**Route one: a Claude account.** The add-in is generally available on Pro, Max, Team, and Enterprise plans.

- *Models.* You see a curated subset of the Claude models, chosen because they work best for Office tasks. Expect that Claude.ai may list more. The organization's model access settings also count, so a model your role does not permit will not appear.
- *Usage.* Activity in the add-in is associated with your existing Claude account and falls under the same usage limits.
- *Data flow.* When you are signed in with the Claude account and connected directly to Anthropic, your conversations go to Anthropic, together with the content Claude reads from the workbook and the files you attach.

**Route two: a third-party platform.** If an organization routes AI traffic through Amazon Bedrock, Google Cloud Vertex AI, Microsoft Foundry, or an LLM gateway, an admin can deploy the add-in without individual Claude accounts.

- *Models.* The platform and the admin's configuration determine what is available. They take the place of the Claude.ai model access settings.

In practice, a user on route one who cannot find a model should consider both the curated list and the permissions of their role. A user on route two should look to the platform's offering and the admin's configuration.